A birdwatching journal app is getting a new teammate, and the developer writing onboarding notes wants a correct paragraph on what happens to Claude trace data once it is sent to the monitoring service.

For Claude Platform's OpenTelemetry export, the paragraph can say the following. The feature is eligible for zero data retention (ZDR), with restrictions that apply to Covered Models. A span, the trace record of a model request or tool use, has the same ZDR eligibility as the feature that produces it, so the notes should point readers to the feature behind each span. HIPAA organizations can export metadata.

Data paths deserve a line too. SDK spans go directly from the developer's environment to the developer's exporter. After delivery, the service that the organization chose holds the data outside Anthropic, and that service's retention and access controls govern it.